Over a busy semester, Hana, a school librarian, has worked through most of an AI course in short bursts between classes. The ideas now feel scattered, and she has started a notebook page trying to connect them on her own. She also wants to know how much is left before she is done.

Her course is "AI Fluency for pK–12 Educators" on Claude Academy, and it ends with two parts of one lesson each. First comes "Putting it all together," which contains the lesson "Tying it all together." After that is "Conclusion and badge," whose lesson is "Closure and enrichment." Once Hana finishes the "Using AI responsibly" part, those two lessons are the ones remaining. She opens "Tying it all together" from the course's lesson list and then moves on to "Closure and enrichment," the final lesson.